Who last changed a memory, and when, are answered in different places. For the author, follow `memory_version_id` to the memory version it references and read that version's `created_by`. For the time, the Anthropic Terraform provider's `anthropic_beta_memory` resource reports a read-only RFC 3339 value named `updated_at`, next to `created_at`, which gives the creation time in the same format.